**DNS, TLS, and availability checks for a host Claude calls through Claude Tag**

When Claude can't get a response from your gateway or API over a Claude Tag federated connection, start with whether the service is up and accepting traffic from Anthropic. Then verify that public DNS resolves its name to a public IP address. Finally, examine the TLS certificate: it should be issued by a public certificate authority, be unexpired, and match the host name. The first attempt may have gone through, so review logs before repeating a data-changing call. These checks address the HTTP 502 whose reason is `upstream request failed`.